To prototype an agent that tests a photo-editing app, a developer plans to let Claude click around on her own laptop, logged in as administrator. That setup does not meet the requirements of computer use, the Claude API tool that lets Claude operate a desktop through screenshots, mouse and keyboard.

Computer use requires a sandboxed computing environment, such as a dedicated virtual machine or a container with minimal privileges. The tool is client-side: Anthropic does not host the desktop, and her application executes the actions Claude requests on whatever machine she supplies. Setting up the sandbox is therefore her job. She should install the photo editor in a dedicated virtual machine or container, grant it only the privileges the tests need, and point her screenshot, mouse and keyboard code at that environment instead of the laptop's own desktop.